Claude Mythos 5.2 (`claude-mythos-5-2`) has the same capabilities as Claude Fable 5.2, which is Anthropic's most capable model open to all customers. Access is what sets the two apart. Claude Mythos 5.2 is available only to organizations verified through Anthropic's verification programs, such as the Cyber Verification Program.